**Token usage reports and the Legacy label in the Analytics API**

Anthropic's beta organization Analytics API, part of the Claude platform, includes two endpoints whose names end in `usage_report`. Both measure token usage rather than money, and both take the form of a `GET` request covering a date range.

The first is Get Token Usage Over Time:

```
GET /v1/organizations/analytics/usage_report
```

It returns token usage over time across the date range. The second is Get Per-User Token Usage:

```
GET /v1/organizations/analytics/user_usage_report
```

Here the result is token usage per user across the date range. The only difference between the two paths is the `user_` prefix, which marks the per-user version.

Each of these endpoints carries the tag "[Legacy]" at the start of its description in the API reference. They belong to a group of four Legacy report endpoints under `/v1/organizations/analytics/`. The two token-usage members are `usage_report` and `user_usage_report`, and the two cost members are `cost_report` and `user_cost_report`. The group is symmetrical: one over-time report and one per-user report for tokens, and the same pair for cost.

Not every cost endpoint falls in that group. The by-dimension cost endpoint, `/v1/organizations/analytics/cost`, has no Legacy label. A reader can tell the four Legacy endpoints apart from it by their shared `_report` ending.